A company missing from a user's Common Room workspace can still be researched through Prospector. To get its `description`, `employees`, `revenueRange`, `subIndustry`, `technologies` and `location`, Claude is instructed to match the domain exactly, setting `groupWebsite` `eq` the domain, because a `like` filter brings back unrelated companies. The object being queried is `ProspectorCompany`. This fallback belongs to the account-research skill of the partner-built Common Room plugin in Anthropic's knowledge-work-plugins repository on GitHub.